Whether sessions still point at a Claude Managed Agents environment decides how it can be taken out of use. Deletion is available only once no session references it. While references remain, the environment can instead be made read-only, and its existing sessions carry on. In the Claude PHP SDK, the read-only route is the beta call `archive` and the removal route is `delete`, both on `$client->beta->environments`.

```php
$id = $environment->id;

$client->beta->environments->archive($id); // sessions may still exist
// or, with no referencing sessions left:
$client->beta->environments->delete($id);
```